# Pairing session: Noor's first agent in the browser

Noor has the `developer` role on a self-hosted Claude Managed Agents server and is signed in to the server's console. Felix, an administrator, sits beside her.

**Noor:** I expected to see the agent from the quickstart. The list is empty.

**Felix:** That agent was created with the server API key, so only administrators see it. Your role shows the agents, sessions, vaults, memory stores, and skills that you created under your own sign-in. The API applies the same roles.

**Noor:** Then I'll make my own. **Agents** in the sidebar, **Create agent**, and **Blank agent** as the starting point. I enter a name and click **Create agent** again. Now I'm on the agent's page.

**Felix:** Click **Start session**. It asks for an environment.

**Noor:** I see several that I never made.

**Felix:** Administrators create environments, and the `developer` and `user` roles see every one. Choose one that a worker is polling. A blank agent's built-in tools, such as `bash`, run on a worker, and with no worker your first tool call would wait until one runs it. I can see each environment's workers on its **Workers** tab, and the second one has a worker.

**Noor:** Selected, then **Create session**. I'm typing my message in the box at the bottom. The page is updating as it works. Now the badge says **Idle**.

**Felix:** Look at the tool call's card. It shows **Approve** and **Deny**, so the call is waiting for you. The badge reads **Idle** during that wait.

**Noor:** And to get back to this session later?

**Felix:** Select **Sessions** in the sidebar, then select it.